Website changes can come from marketers, designers, developers and also agents, and one Claude Marketplace listing supports all four groups while keeping controls and governance built into the product. Its tools cover building a site, managing it and optimizing it. Anthropic announced this partner on November 4, 2026 in the marketing and creative category, and its name is Webflow.